**We just enabled the Compliance API. When does last year's activity get backfilled?**

*I assumed the Activity Feed would fill in our older events after a day or two.*

It won't. Recording in the Compliance API Activity Feed (the log of organization events) is not retroactive. The feed reaches back at most to the moment the Compliance API was first enabled for your organization, and activity from before then is not backfilled.

One category behaves differently. If your organization is enrolled in Access Transparency, Access Transparency events are recorded even while the Compliance API is off. You may therefore find some of those events with dates earlier than your first enablement, which doesn't mean that other history is on its way.